`safeguards_storage`, under `inference_data_privacy` in the Anthropic Terraform resource `anthropic_beta_workspace`, sets where the data that Anthropic's safeguards systems retain for the Workspace goes. With `external`, the data goes to the External Storage that `external_storage_id` names, once the attach takes effect. With `internal`, there is no External Storage: the data goes to Anthropic's storage or, on a cloud provider's platform, to that provider's storage.

```terraform
safeguards_storage = { external = { external_storage_id = "estrg_..." } }
```